Ben wrote a terminal chat app with a display function that checks whether it was handed a live stream or a finished reply. Since upgrading the Anthropic Python SDK from `0.x` to v1, objects from `client.messages.stream()` fall into the wrong branch.

His check is `isinstance(obj, Stream)`. The classes `MessageStream` and `AsyncMessageStream`, which `client.messages.stream()` yields, stopped inheriting from `Stream` and `AsyncStream` many releases ago. A compatibility shim kept such checks passing with a `DeprecationWarning`. Version 1 removed the shim, so the check now returns `False`.

Ben tests for the concrete class instead:

```python
from anthropic.lib.streaming import MessageStream

if isinstance(obj, MessageStream):
    ...
```

The change applies only to checks meant for message streams. `Stream` remains the right class when the object is a raw stream from `create(stream=True)`.